# Design note for plugin authors: hooks that should work over SSH in Claude Desktop

Claude Desktop SSH remote sessions run the Claude Code engine on a host and copy plugins to it from the device. Several authoring choices decide whether a plugin's hooks, or the plugin itself, reach the host.

**Features that leave the hooks behind.** A plugin runs on the host without its hooks if it declares `userConfig` options or dependencies. A mod has the same result: Claude Desktop omits the whole `hooks` directory, so neither the hooks nor the mod run on the host. Distribution matters too, because a plugin from a marketplace that the user added from a folder or file on the device arrives without hooks.

**Declaring hooks in the manifest raises the stakes.** Manifest-declared hooks go to the host in Claude Desktop 20.3155.0 or later. If the device runs an earlier version, or the plugin's hooks stay on the device, such a plugin isn't copied at all. A manifest with both hooks and `userConfig` options therefore keeps the entire plugin off the host.

**Installation and launch paths can also block the copy.** A plugin that only the device's Claude Code managed settings install and turn on isn't copied. Nor is a plugin copied when the session starts through a host launcher that locates Claude Code itself and isn't named in the host's managed settings. Once those settings name the launcher, hooks are copied.

**Write for the host's environment.** Hooks that do arrive run with the host's variables. One that only the device sets, and that Claude Desktop doesn't send, is empty, so a hook that deletes or writes under that path can delete or write other files.